A procurement assistant logs the cause of every halted turn. Its developer noticed that when a purchase was awaiting sign-off at the time of a halt, the cause sometimes showed up afterward and sometimes never did.

In Claude Managed Agents (beta) with async tools, scripts make the agent's tool calls. If a call waits on you after a stop, the thread goes idle with `requires_action` in place of the stop's reason. What follows depends on the stop.

At the budget, the script continues after your answer or the server ends it, and `budget_reached` arrives once no script is open.

At any other stop, no later idle event carries the stop's own reason. A subagent's thread doesn't terminate, and the agent can continue after your answer or message. The logger should wait for a delayed reason only in the budget case.